A tool that reads Claude for Government audit events or usage reports can move to a fresh credential with no gap in its data, as long as the old key stays active until the new one is proven. Make a second admin API key whose **This key can read** selections match the first, point the tool at it, and check that data keeps arriving. Only then revoke the earlier key, which completes the rotation.